An events coordinator has built a handy automation for drafting speaker briefs, and his manager wants the whole department to use it on Monday. He wonders what to check before handing it over. Miro's practice offers a short list. Kate Hostetler, Senior Product Marketing Manager at Miro, told Anthropic that before a shared Claude Cowork skill rolls out team-wide, it gets a quality pass with three questions: "does it cite sources, does it respect data boundaries, does it conflict with another skill?" A skill here is something a colleague builds for Claude Cowork that others on the team can then run. Her reasoning is that once a whole team is building, nobody can personally check every output, so the standards must sit inside the skills. The coordinator can put his own skill through those three questions before the rollout.